**Editor's corrections to a draft wiki page on Managed Agents sessions**

A teammate drafted notes on `ant beta:sessions connect`, the `ant` CLI command (1.32.0 or later) that attaches to a Claude Managed Agents session. Four sentences need fixing.

*Draft: "The browser viewer from `--web` is for watching only."*
Correction: both views can message the agent, interrupt it, and allow or deny tool calls. They differ in multiagent sessions. The browser follows all threads, while the terminal follows just the primary thread, which includes the messages between the session's agent and the agents it delegates to.

*Draft: "Press Enter to add a line to your message."*
Correction: in the terminal view, Enter sends the input as a `user.message` event. Line breaks come from Alt+Enter or Ctrl+J. Also mention that a `terminated` or deleted session gives a read-only view.

*Draft: "Bookmark the viewer URL."*
Correction: the URL opens once, within 2 minutes of printing. The tab that opened it can be reloaded, and any other location requires rerunning the command. A "File not found" or `ERR_FILE_NOT_FOUND` page does not consume that opening. It appears when the browser can't access the system temporary directory holding the redirect file used by the latest `ant` version.

*Draft: "If the viewer fails, try it from another computer."*
Correction: the local server rejects other machines. On the CLI's machine, first paste the URL into the address bar within the 2 minutes. Next, press Ctrl+C, rerun with `--no-browser`, and paste the fresh URL. Last, press Ctrl+C and drop `--web`. Without a browser on that machine, go straight to the terminal view.